**Someone told me the Batch API discount only applies to the prompt side. For Claude Opus 4.6, do I still pay full price for what it generates?**

No, the discount covers both directions. The base price of Claude Opus 4.6 is $5 per million input tokens and $25 per million output tokens (written $5 / MTok and $25 / MTok, where MTok means one million tokens). Batch API requests are 50% off on input and on output, which works out to $2.50 and $12.50 per million tokens.

Take a job with 4 million input tokens and 2 million output tokens. At base prices, that is $20 for input plus $50 for output, or $70. Sent through the Batch API, the same token counts cost $35.